The Tasklet team had years of production experience with every major model family before it started Tasklet, and it found that most models handle single-turn questions well. The difference appeared when a task required iteration. CEO Andrew Lee said that on tasks where a model must call a tool, think and iterate, other models get off track after a few iterations, whereas “Claude can just iterate a lot longer at a high quality level.” When Anthropic wrote its case study, Tasklet used Claude Sonnet 4.6 and Claude Opus 4.6.